# Worked example: adding rate limiting in a Claude Code cloud session

A developer needs rate limiting on a search endpoint and knows precisely how it should behave. That makes the job a good candidate for a Claude Code cloud session, which is a session that runs on cloud infrastructure against a GitHub repository instead of on the developer's machine. Cloud sessions fit well-defined tasks: when you can state exactly what is required and don't expect to steer midway, you can start the task and return once it is finished.

The developer asks for test-driven development (TDD), in which tests that define the expected behavior are written first and code is then written to pass them:

```
Add rate limiting to the /api/search endpoint.

The rate limiter should:
- Allow 100 requests per minute per API key
- Return 429 status when limit exceeded
- Reset limits after 60 seconds
- Track different API keys independently

Use a TDD approach: write comprehensive tests first, then implement the rate limiting logic to pass them.
```

Each of the four bullets is a concrete behavior that a test can check, and the last line sets the order of work.

From here Claude Code proceeds without supervision. The tests serve as clear validation criteria, and when one fails, Claude uses the failure to identify the problem and fix it. Backend changes suit this method particularly well, since their behavior can be validated through automated testing.

Expect the task to take longer than a simple code change. The developer doesn't need to watch it, because it can complete in the background. At review time the pull request contains both the tests and the rate-limiting implementation, and the passing tests give confidence that the solution works.